**I saved results for several RAG variants, but one is missing from the Cookbook's comparison chart. What decides which ones get drawn?**

The chart comes from a Python helper in the Claude Cookbook guide "Retrieval augmented generation":

```python
def plot_performance(results_folder="evaluation/json_results", include_methods=None, colors=None):
```

It loads every file ending in `.json` from `results_folder` to compare RAG methods. A file that is not valid JSON is skipped with a printed warning, and so is a file with no `name` field. If you pass a list as `include_methods`, only results whose `name` is in that list are kept, while the default `None` keeps all of them. Results are also dropped when they lack any of `average_precision`, `average_recall`, `average_f1`, `average_mrr` or `end_to_end_accuracy`. Check the warnings, then check that `name` matches your list exactly.